Diego copied a set of example hook scripts into his online shop's codebase, started the agent from the frontend folder, and saw no sign that the checks were running.

The README of anthropics/cwc-long-running-agents covers this case: hooks are not loaded when `claude` is launched from a subdirectory. He has to run `claude` from the directory that contains `.claude/`.

Two other adjustments come before relying on the hooks. He should point `RESULTS_FILE` at his project's actual results file, the file that records whether each feature passes. He should also adjust the evidence-file pattern in `track-read.sh`, which determines which files, such as screenshots, console logs and result files, count as evidence.